**A metric from my scratch script changes which variant wins**

*Halfway through hill-climbing my Claude app's eval, I wrote a throwaway script for a new metric, and now a different variant looks best. What should I do?*

Stop and make the metric part of the eval before picking a winner. There are four steps:

1. Add it to the grader in your eval runner, so every result row carries it.
2. Declare it under `metrics` in `_state.json`.
3. Re-grade the existing variants in place, so old and new variants are compared on identical terms.
4. Rebuild the report and the status table.

Make the recommendation only after the rebuild, when anyone can check the deciding number in the flow directory (the folder holding the run's files).